An engineering manager at a logistics company hears that some of her team's coding requests take minutes. Her dashboards show usage totals, but she cannot tell which model calls and tool runs came from one particular question a developer typed.

Claude Code's distributed tracing, which is in beta, fits this need. It exports OpenTelemetry spans, which are timed records of individual operations, and those spans link a user prompt to the API requests and tool executions that the prompt triggered. She can open one prompt in her tracing backend and follow what it set off.

Tracing is off by default, so no spans arrive until someone enables it. That takes `CLAUDE_CODE_ENABLE_TELEMETRY=1` and `CLAUDE_CODE_ENHANCED_TELEMETRY_BETA=1` together, plus `OTEL_TRACES_EXPORTER` to choose where Claude Code sends the spans.